Where does the setup begin? A Python developer at a greenhouse-equipment maker has beta access to the feature she needs and an agent that should open warranty tickets on an MCP server as itself. She has nowhere yet to put the credential.

For workload authorization grants (WAG), the by-request beta in Claude Managed Agents that lets an agent call an MCP server under its own identity, the first step is creating a vault to hold `wag` credentials. With the Python SDK:

```python
vault = client.beta.vaults.create(display_name="Service accounts")
print(vault.id)
```

The printed ID looks like `vlt_011CZkZDLs7fYzm1hXNPeRjv`. She copies it, because the next step, adding the `wag` credential, takes that vault ID. The call requires permission to create vaults and credentials in the workspace where her agents run, and an Admin API key won't work.